**Decision guide: is Claude in PowerPoint the right fit?**

The questions below help a person decide whether Claude in PowerPoint (also called Claude for PowerPoint) matches the job in front of them.

*Do you want to stay in PowerPoint while you work?* If so, this product fits. It lets you both build and edit presentations from inside the app, with no need to leave it.

*Are you starting with nothing but an idea?* Claude in PowerPoint can create a new deck from a prompt, so a written request is the starting material.

*Do you have slides whose content needs to change?* Editing slide content is one of its basic abilities, alongside generating new slides. A need for revision points to the same product as a need for a fresh deck.

*Does the presentation have to look like your brand?* Claude in PowerPoint helps keep everything on-brand from the start of building the deck, meaning that brand consistency is part of the work from its first step.

*Do you want a quick introduction before trying it?* Claude Academy has a video tutorial called "Building a PowerPoint with Claude." It takes 4 minutes to watch and covers three basics: making a new deck from a prompt, editing slide content, and keeping the presentation on-brand.

A person who answers yes to any of the first four questions has a need that Claude in PowerPoint addresses directly.